**I keep hearing that we should build our own shortcuts in Claude Code for jobs specific to our company. What are those, and what would they look like?**

They are custom slash commands, and Anthropic's guide "Scaling agentic coding across your organization" recommends that pilot users create them, tailored to the organization's codebase and standards. Each is named with a leading slash. The guide suggests three examples:

- `/migrate-db` for database schema updates
- `/add-feature` with company-specific boilerplate
- `/fix-security` for common vulnerability patches

These three are illustrations of commands a pilot group would create itself in Claude Code. The task sits in the first stage of the rollout, when a pilot group of developers already comfortable with AI-assisted tools is adapting Claude Code to the organization.